To have a merchant digest produced each morning, no particular scheduler is required: any job runner will do, set to the store's morning schedule. The runner's secret store should provide the credential. Retries should follow the exit status, which is 2 when no credential worked and 1 for any other failure, and the file written with `--out` should be retained as the artifact of the job. These recommendations come from the scheduled-digest README in Anthropic's commerce-agents repository and apply to its script `run_morning_digest.py`.